**Why a `claude -p` run refused a tool call**

A tool call that prompts the developer in an interactive Claude Code terminal session, and that is refused outright under `claude -p` because no one is there to respond, may be matching an `ask` entry set by the organization. Those entries come from **Built-in tool policy** in the Enterprise Admin Console (**Organization settings > Desktop 3P > Capabilities**). The policy needs Claude Code 2.1.339 or later. Administrators can't use it to pre-approve calls in the terminal, since `allow` entries have no effect there.